"Customer support agent" is the title of a use-case guide that Anthropic publishes for Claude Platform. It builds a chatbot on Claude with three abilities. The bot answers questions about a company's products, keeps the conversation on its assigned subject, and generates quotes through tool use, in which Claude sends a request for a tool along with the information that tool needs. The running example is car insurance support, where the tool is a quote generation API.